# Worked example: piloting in-app Google sign-in, then exporting the configuration

Priya administers Macs for a design team. Her company subscribes to Claude Models on Google Cloud (Anthropic managed), which is the Claude API run by Anthropic and billed through Google Cloud. She wants Claude Desktop on 3P users to sign in with their own Google accounts and install no extra tools, so she picks in-app Google sign-in.

Priya finishes the authentication setup first. Her devices run Claude Desktop 19.28495.1 or later, as this method requires, and she has created a **Desktop app** OAuth client in the Google Cloud project and copied its ID and secret.

On her test machine she opens **Developer > Configure Third-Party Inference…**. Under **Connection**, she picks **Claude Models on Google Cloud (Anthropic managed)** as the **Inference provider** and enters the **Google Cloud project ID** and **Claude workspace ID**.

For **Credential kind** she selects **Interactive sign-in**. She pastes her values into **Google OAuth client ID** and **Google OAuth client secret**, and she leaves **Google OAuth scopes** empty. Interactive sign-in needs at least one full model ID under **Models**, so she adds `claude-sonnet-5-5`, the same ID that the Claude API uses.

She skips the **Test connection** button, which can't check this method. Instead she clicks **Apply Changes** and **Save & Restart**. After the restart she clicks **Sign in with Google Cloud**, completes the sign-in and sends a message. Claude's reply confirms that the connection works.

To cover the rest of the team, Priya reopens the configuration window, clicks **Export**, and deploys the exported file with MDM.